A token or key in the query string of a page that Claude fetches from Excel, PowerPoint, Word, or Outlook reaches the custom OpenTelemetry collector exactly as written, unless its parameter is on a short list. Claude for M365 masks `AWSAccessKeyId`, `Signature`, `sig`, `X-Goog-Signature`, `X-Amz-Signature`, `X-Amz-Credential`, and `X-Amz-Security-Token`, whatever their letter case. The masking extends one level into an address nested inside another parameter, such as a link rewritten by a mail filter. Masked values appear as `REDACTED`.